**The gateway certificate fingerprint in Claude Code**

The gateway certificate fingerprint is a SHA-256 fingerprint of the Claude for Government gateway's TLS certificate. The first time each user connects from a device, Claude Code (early access in Claude for Government) shows its first 16 characters and asks the user to trust it. The agency's Anthropic representative provides the expected value. Administrators publish it to users with the rollout and again when the certificate is renewed. Users compare the two while ignoring colons and letter case.